**Worked example: signing in on an app's site with a Claude account**

Priya opens the login page of a note-taking app and sees "Sign in with Claude," a beta option that some apps offer for using a Claude account as the login. Other apps label the button "Continue with Claude."

She clicks it and is asked to log in to Claude, although she is already logged in. That prompt can appear before the approval page, so she checks that the address is auth.claude.com and continues with Google; her email address would also work. Had she seen "Your organization requires single sign-on (SSO)," she would have logged in through her organization's SSO. "Sign in again to continue" would have meant logging in to Claude once more.

At the bottom of the approval page, the email address belongs to the wrong one of her two Claude accounts. She clicks "Switch account." Next she checks the app's name and web address, since Anthropic doesn't manage these apps, and the app's own terms and privacy policy govern what she shares. An app she didn't recognize or trust would get "Decline." She reviews the request, clicks "Authorize," and returns to the app, which asks her to finish its own sign-up steps.

Priya was new to this app. An existing account would have changed things:

- **Created with Claude:** "Continue with Claude" signs her back in.
- **Same email as her Claude account:** the app might open it or ask her to log in to it once, as each app decides.
- **Different email:** she should select "Use a different login." Continuing with Claude may produce a second account, which Anthropic can't merge; she would have to contact the app's team.